# Forum thread: "Do I forward the Verification Portal link?"

**Question.** We resell Claude access and onboard customers to Enterprise Frontier Safeguards (EFS) on Claude Platform with a Java service. After we marked a user profile as eligible, the Claude Console displayed a link to https://portal.anthropic.com. Should the customer get it? Also, we create the profile and mark it in two calls. Is that required?

**Answer.** You don't need that Verification Portal link. The Console might show it when you add or mark a user profile, but for a customer you marked, Anthropic accepts your mark as a substitute for its own verification. On Claude Platform you neither create an EFS verification link for that customer nor send one.

Confirm that the mark itself was justified. If you marked without Anthropic's eligibility list, the customer has to meet your eligibility criteria, Anthropic has to have approved those criteria in writing, and the customer has to have a direct agreement with you.

One call is enough. Add two things to the user profile create request:

1. The `platform-efs-attestation-2026-11-05` beta.
2. The `policy_attestations` field.

In the SDK and the CLI, use the beta create method and pass the beta to it. If you later offer zero data retention (ZDR), both additions stay identical.

**Follow-up.** Searching our Java code completion for `policy_attestations` finds nothing.

**Answer.** The casing changes with the language:

| Name | Java, PHP | C#, Go |
| --- | --- | --- |
| `policy_attestations` | `policyAttestations` | `PolicyAttestations` |

The status that you read afterward, `programs.efs.status`, appears as `Programs.Efs.Status` in C# and Go.